A platform engineer reviewing a Claude connector asks whether someone holding an upload link could write to it twice or send more bytes than declared.

Under the experimental MCP extension `io.modelcontextprotocol/files`, the server gives Claude an upload target: a URL and headers for sending one file. If the URL's signature can cover headers, it should cover `Content-Length` and a write-once condition, both as headers and not in the query. The condition must be one that the storage enforces, such as `If-None-Match: *`.

The condition goes in the target's `headers`. `Content-Length` stays out, because Claude sets it to the file's `size` when the target has no `form` field.

```json
{
  "fileId": "file-1",
  "url": "https://upload.example.com/u/01JD3V7K2M?sig=...",
  "headers": { "Content-Type": "application/pdf", "If-None-Match": "*" },
  "credentials": "omit"
}
```

The extension may still have breaking changes.